The `anthropic-workspace-id` header names the workspace for Claude API requests made with a key that is not scoped to one workspace. In the Anthropic Go SDK it is set on the client through `option.WithHeader`, which takes the header name and then its value, a workspace id beginning with `wrkspc_`.

```go
client := anthropic.NewClient(option.WithHeader("anthropic-workspace-id", "wrkspc_..."))
```